A payout that has not been split yet, or a supplier bill that has not been entered yet, can leave a Xero bank line unmatched for a good reason. Anthropic's month-end-prep skill (Small Business plugin) therefore has Claude treat unreconciled lines as unfinished work rather than mistakes: name them, count them, and let the owner decide. The owner gets a list to reconcile in Xero before the close moves on. The number and amount are reported in Step 2, and the count reappears in the Step 6 summary's "Needs attention" row.